In a chess-coaching app, the agent asks a custom tool, the developer's own position evaluator, to score a student's move. The evaluator finishes and writes its score to the app's logs, yet the coach never comments. The session in Claude Managed Agents shows as idle with `stop_reason: requires_action`.

The score has not reached the session. After a custom tool call, the application provides the result itself by sending a `user.custom_tool_result` event to `POST /v1/sessions/{id}/events`. In Python, the method for sending events is `client.beta.sessions.events.send`, which takes the session ID and an `events` list. A session blocked on this event can sit idle with `requires_action`.

The same stop reason also appears when a call is waiting for approval, which is answered by `user.tool_confirmation` instead. The chess app's handler should check which kind of tool event is pending, because an evaluator's score belongs in `user.custom_tool_result`.